**The `ptp` table and its four files**

`ptp` is a reference table in the fraud-detection skill of Anthropic's anthropics/healthcare repository, whose detectors cover NCCI PTP/MUE edits. The data is tab-delimited, has a 6-row banner header and ships as 4 files, two ending in `.TXT` and two in `.txt`. The skill reads them with:

```
glob:"*.[tT][xX][tT]"
opts:{skip:6, delim:'\t', columns:{…}}
```

Ingestion happens only on the fourth file, f4, so that all parts are present.